**Q: I wrote a small MCP server that my coworkers want to use, but half of them don't have Node installed. Is there some way to hand them a single thing that just works?**

A: Yes, that format is MCPB. An MCPB is a local MCP server packaged together with its runtime. Your coworkers install one file, and the server runs without Node, Python or any other toolchain on their machines. The build-mcpb skill, part of Anthropic's mcp-server-dev plugin, calls MCPB the sanctioned way to distribute local MCP servers. That skill intends it for servers that have to run on the user's own computer, such as ones that read local files or drive a desktop app.